# Resources in the Model Context Protocol

A language model often needs material that it was never trained on: the files of a project, the schema of a database, or information that belongs to one application. The Model Context Protocol (MCP) gives servers a standardized way to share such data with clients, and it calls each piece of shared data a resource. A URI, as defined in RFC 3986, uniquely identifies every resource. This passage describes resources in the 2026-07-28 version of the specification.

Support begins with a declaration. A server that offers resources MUST declare the `resources` capability:

```json
{
  "capabilities": {
    "resources": {
      "listChanged": true,
      "subscribe": true
    }
  }
}
```

The two fields inside it announce optional notification features.

Discovery comes next. A client learns what is available by sending `resources/list`, an operation that supports both pagination and caching. Its `cursor` parameter is optional. To obtain the data itself, the client sends `resources/read`. One read does not always yield one item: the server MAY return several resource contents, as when a directory resource is read and the contents of several files come back together.

What happens to a resource afterward is the decision of the host application. MCP resources are application-driven by design, so the host determines how to incorporate them as context according to its needs. One application might present a tree or a list from which the user selects explicitly. Another might offer search and filtering. A third might include resources automatically, guided by heuristics or by the AI model's own selection. The protocol mandates none of these patterns, and an implementation is free to use any interface that suits it.